**Keep-alive premium by pause length**

Keep-alive requests, which refresh the Claude API's 5-minute prompt cache while a conversation waits, grew costlier relative to the 1-hour cache as the wait before every turn got longer. Anthropic re-billed each Claude Sonnet 5.5 keep-alive session's own tokens at 1-hour cache prices and compared:

| Pause before every turn | Keep-alive versus 1-hour |
| --- | --- |
| 6 minutes | 7% more |
| 20 minutes | 9% to 10% more |
| 45 minutes | 66% to 73% more |

The 6-minute figure excludes one run in which two keep-alive requests timed out.